A game developer ends every Claude Code prompt with `think step by step` and `be thorough`, believing that these words switch on a deeper reasoning mode. On a tricky physics bug he stacks both phrases and sees little difference.

Claude Code treats those phrases as ordinary prompt text. They aren't keywords, and they unlock nothing. The main control for how hard Claude thinks is the effort level, a setting of its own that is separate from the wording of a prompt. Phrases like his can still nudge Claude within whatever effort setting is active, but they won't lift it past that setting.

For the physics bug, the thing to change is the effort level. The words in his prompt are better spent on information Claude lacks, such as the file involved, the symptom and what a fix should look like.